A beekeeping app turns spoken hive-inspection notes into tool calls with fixed fields. Months in, one inspection record never shows up, and the developer starts diffing raw replies by hand to find out why.

The app uses the tool runner (beta) in the Claude Python SDK, the helper that runs tools and manages the request loop, so there is a direct signal to read. In rare cases a response doesn't match the schema you supplied. On models later than Claude 5.5, the stop reason `schema_enforcement_failed` can tell you when that happened. Look for it on the final message:

```python
final_message = runner.until_done()
if final_message.stop_reason == "schema_enforcement_failed":
    print("Output did not match the schema")
```

Here `runner` comes from `client.beta.messages.tool_runner(...)`. When a JSON output format is set, the runner can raise a parse error instead, so handle that path too.